Suppose only one of your projects should reach the model provider through your organization's LLM gateway proxy. Claude Code supports this with a settings file scoped to one project, `.claude/settings.local.json`. How the file comes into existence matters for keeping the gateway key out of version control. When Claude Code itself saves a setting to it, the global gitignore gets an entry for the file. Writing it manually, or asking Claude to write it, leaves that step to you, and the gitignore entry should be in place before the file is created.